The marker "— pending [meeting-intelligence tool / CRM notes]" appears in an advisor's prep document only when neither the meeting-intelligence tool nor the CRM notes can be used. One of the two is enough to populate Relationship Signals, and an empty or unmaintained task list holds nothing up. With both missing, the heading stays in the document with that marker instead of being dropped. The instruction follows the Connector Placeholder Convention of the `/pre-meeting` skill in Anthropic's Claude for Financial Advisors plugin.